**`Mail.ReadWrite`, `MailboxSettings.ReadWrite` and `Calendars.ReadWrite`**

These three write permissions belong to the Microsoft 365 connector for Claude Desktop in Claude for Government, and each is selected under **Access** on the **Microsoft 365** card.

- `Mail.ReadWrite` lets Claude create, edit and delete drafts; trash, restore and delete messages; mark messages read or unread; and apply and remove categories on messages.
- `MailboxSettings.ReadWrite` lets Claude create and delete the member's mail rules, manage categories and configure automatic replies.
- `Calendars.ReadWrite` lets Claude create, update, delete and respond to calendar events.